Say an app requests `profile` while that scope isn't allowed for it. With a standard authorization request in signing in with Claude, a Beta Service, the outcome is an error page and the app receives no redirect. Stopping the request for `profile`, or enabling it on the app's **Permissions** tab, resolves the failure. Had the app sent the scope to the token endpoint or in a pushed authorization request (PAR), it would have received an explicit error: `invalid_scope`.